To attach a resource to a Managed Agents session from Rust, look for `add` rather than `create`, because the Anthropic Rust SDK has no `create` method for session resources. The request is a POST to `/v1/sessions/{session_id}/resources`, its argument is a `ResourceAddParams`, and awaiting it gives back a `BetaManagedAgentsFileResource`. The method belongs to the beta accessor `client.beta().sessions().resources()`, which also offers `retrieve`, `update`, `list` and `delete`, for five methods in total.

```rust
// add_params is a ResourceAddParams
client.beta().sessions().resources().add(add_params).await // BetaManagedAgentsFileResource
```